A design lead notices that some assistants make the same borderline choices her team would make, while others need every preference spelled out. She would like a phrase for that quality.

"Taste alignment" is the term coined by Yusuke Kaji, General Manager of AI for Business at Rakuten. It refers to a model's judgment on ambiguous calls lining up with his team's judgment, even with minimal guidance.

Kaji applied it to Claude Fable 5 in Anthropic's July 2026 article about Rakuten. Addressing Anthropic, he said: "Taste alignment is smoother with Fable than any previous model from your company, or any other model we've used." The comparison therefore covers earlier Anthropic models and the other models Rakuten had used. His team listed matching their taste as one of three behaviors separating Fable 5 from its predecessors, alongside re-checking assumptions and returning to first principles.